**Paths that survive being shared**

Kenji, a technical writer, hard-coded his home folder into the commands he gave an agent, and they broke on a coworker's computer. In a longer help file inside a subfolder, he also prefixed script paths with `../`.

An Agent Skill needs neither habit. Bundled files are referenced with relative paths from the skill directory root. The agent resolves those paths automatically, so absolute paths are unnecessary. In `SKILL.md` he writes:

```bash
python3 scripts/process.py --input results.json
```

Support files such as `references/*.md` follow the same convention. A script execution path in one of their code blocks is relative to the skill directory root, not to the `references` folder, because the root is where the agent runs commands. Kenji drops the `../` and uses `scripts/process.py` in both places.